MCP (Model Context Protocol) handling in Claude Code changed in two ways in version 2.1.84. Tool descriptions and server instructions from MCP servers were capped at 2KB, to prevent OpenAPI-generated servers from bloating context. Servers configured both locally and via claude.ai connectors began to be deduplicated, and in that case the local config wins.